**Defining a Claude Managed Agents agent as code**

To keep a Claude Managed Agents agent in Terraform configuration, you need to supply only two things: the model it runs on and a name that people can read. These go in the `model` and `name` arguments, the only required ones. The resource that takes them is `anthropic_beta_agent`, part of Anthropic's Terraform provider. That provider is public beta software, so breaking changes may require configuration updates, and it is installed with `source = "anthropics/anthropic"`.